**Is `claude_project_id` supposed to look the same for every project? I added format validation and it rejects some tag responses.**

Loosen the check, because claude.ai has two kinds of project: classic projects and projects in the new projects experience. When a response from the project tag endpoints concerns a project in the new projects experience, `claude_project_id` holds that project's `chan_` ID. If your rule was built from classic projects alone, the rejected responses are probably these, and they are valid. An upgraded project falls in this group too, since an upgrade creates a project in the new projects experience with its own ID. The project tag endpoints are in beta under the header `ce-project-tags-2026-10-09`.